**Editing a sent `system` message to free the name `wait`**

A `system` message has to change when one of its `tool_addition` blocks defined a custom tool named `wait` and so replaced the async wait tool. Whether the tool is renamed or the block removed, the cost depends on timing. If the Claude Messages API already received that message, the edit invalidates the prompt cache from that point on, and later thinking blocks can fail the prefix check. On a message thread, finish by replaying the conversation in a new create request.